A developer asking which classes sit at the centre of the Zoom Probe SDK gets a two-item answer from the Zoom plugin for Claude. This partner-built plugin, found in anthropics/knowledge-work-plugins on GitHub, carries a probe-sdk skill whose reference map separates core classes from core methods and from key enums and constants. The class list has two entries, and they are `Prober` and `Reporter`.